# Code Review: A Shell Script That Calls Claude Code

The submitted script was meant to explain a log file and record which Claude Code sessions exist:

```bash
claude auth status --text | grep -q "ok"
claude "explain logs.txt"
claude agents > sessions.json
```

**Line 1.** The `--text` output of `claude auth status` is the human-readable form. A script should test the exit code, which is 0 when logged in and 1 when not. If the script must know how the user authenticated, it should read the default JSON output, where `authMethod` holds one of six values: `none`, `claude.ai`, `oauth_token`, `api_key`, `api_key_helper`, or `third_party`.

**Line 2.** Without `-p`, this starts an interactive session. The form `claude -p "query"` queries via the SDK and exits, and it accepts piped content, so the log can be sent through a pipe.

**Line 3.** Plain `claude agents` opens agent view, which requires an interactive terminal. For scripting, `claude agents --json` prints the active sessions as a JSON array. Completed background sessions are included when `--all` is added.

**Addition.** Background sessions are hosted by a supervisor. `claude daemon status` prints its state, version, socket directory, and worker count, and exits 1 if it isn't running, which the script can report.

```bash
if ! claude auth status > auth.json; then
  echo "Not logged in"
  exit 1
fi
cat logs.txt | claude -p "explain"
claude agents --json --all > sessions.json
claude daemon status || echo "Supervisor is not running"
```